**Q: Any numbers showing Claude Managed Agents beats a plain prompting loop?**

Anthropic reported one in its April 8, 2026 announcement. In Anthropic's internal testing around structured file generation, Claude Managed Agents improved outcome task success by up to 10 points over a standard prompting loop. The largest gains came on the hardest problems. Three conditions go with that figure: it comes from Anthropic's own internal testing, it concerns structured file generation specifically, and 10 points is the upper end of the improvement ("up to 10 points") and not an average.